Agent Proxy, which injects Claude Tag's credentials at the network boundary when Claude works from Slack, evaluates a request in a fixed order. It checks the channel's credentials and domain entries first, then the workspace's, then the organization's. Inside each of those three levels, it goes through the credentials and domain entries by priority.